**Q: I set the PR footer option to false in Claude Code, yet one session still shows a link to a pull request. Did the setting fail?**

Probably not. First confirm that the key is in `~/.claude.json`, because Claude Code ignores it in `settings.json`:

```json
{
  "prStatusFooterEnabled": false
}
```

With that value, Claude Code skips the footer's pull request and merge request check and hides the badge, which is the indicator for the current branch's open request with its colored status underline. The default is `true`.

One exception explains what you may be seeing. A session that you attached to from agent view can still show a plain link to a pull request linked to that session, even when `prStatusFooterEnabled` is `false`.